The `try`/`except` wrapped around Claude calls in a chess-coaching app has never caught a failed consultation, yet some game reviews clearly went out without the stronger model's input.

Nothing is raised because the request succeeded. The app uses the advisor tool on the Messages API (beta, header `advisor-tool-2026-03-01`), which lets an executor model consult a higher-intelligence advisor model. When the advisor call fails, the executor receives the error and finishes without further advice. The failure is recorded in the response content, as an `advisor_tool_result` block whose `content` has the `type` `advisor_tool_result_error` and an `error_code`:

```json
{
  "type": "advisor_tool_result",
  "tool_use_id": "srvtoolu_abc123",
  "content": {
    "type": "advisor_tool_result_error",
    "error_code": "overloaded"
  }
}
```

To spot reviews written without advice, the app scans each successful response for blocks of this shape.